Typically 15-25 years is the retention period a sponsor specifies for study records, while the regulatory periods are 2 years from different starting points. Drug studies count from marketing application approval or closure of the IND (investigational new drug application), under 21 CFR 312.62. Device studies count from when the investigation is terminated or concluded, under 21 CFR 812.140. ICH-GCP's minimum runs from the last approval of a marketing application, and local regulations may require longer. These durations are as stated by Anthropic's clinical-trial-protocol skill (`anthropics/life-sciences`).